A property-management tool running on Claude Platform on AWS shows a green badge beside each landlord whose record looks clear. One landlord's requests are being refused while the badge stays green.

The badge rests on data that isn't dependable on that platform. Each landlord has a user profile, a per-customer record with a `uprof_` ID. Its `enforcement_status` summarizes the restrictions and bans, called actions, that Anthropic has open, and `enforcement_actions` lists them. On Claude Platform on AWS these fields don't always report actions. A profile there may display an open action, or it may read `unrestricted` with an empty `enforcement_actions` list while an action is open.

The team shouldn't present `unrestricted` as proof that a landlord is clear. When asking Anthropic about a refused request, it should include the request ID and the user profile's ID.